**Two 400s from compaction in my agent loop. One hits mid tool use, the other says `bound to a different conversation`. Related?**

They have separate causes. Both come from on-demand compaction requests on the Claude API (beta header `compact-2026-09-04`).

The first occurs when the final `assistant` turn ends with a tool call that has no result yet. Send that turn's tool results, then ask for the summary.

The second applies to models with preserved thinking. A thinking block inside your compaction request failed the prefix check, and the error message describes it as `bound to a different conversation`. Handle that error in your code first and compact afterward.